**Where do upstream server addresses go once egress is restricted?**

After outbound traffic is locked down on a Helm-deployed MCP tunnel (Claude Platform, research preview), the pod still has to reach its upstream MCP servers and the tunnel edge. The lockdown is opt-in through `networkPolicy.egress.enabled: true`, unlike inbound traffic to the proxy pod, which `networkPolicy.ingress.enabled: true` already denies by default. Egress from cloudflared to the edge is permitted separately by `networkPolicy.egress.cloudflaredEgressCIDRs`. The upstream servers, given as CIDR ranges or pod label selectors, go in `networkPolicy.egress.mcpServers`.